Advertisers who want reports on return on ad spend (ROAS), cost per acquisition (CPA) and cost per click (CPC) will find all three named in one paid search listing on the Claude marketplace. Audits of wasted spend and diagnostics for Quality Score are included in the same product, the plugin Adspirer Search Ads.